**Can I tack `organization_id` onto an upload or delete so it lands in a different organization?**

No. In the Claude Enterprise Plugins API, `organization_id` is a query parameter for reads. Any `GET` endpoint takes it, and writes do not accept it:

```
GET /v1/organizations/plugins?organization_id={organization UUID}
```

A `write:plugins` key writes only to the organization it was created in. On reads, the parameter is optional for most keys: leave it off and the key reads the organization it was created in. The exception is a key with no organization of its own, which must supply `organization_id` every time. Naming a linked organization works only with a `read:org_audit` or `read:compliance_org_data` key created for all linked organizations.